**Opus 5.6 data retained without a new setup step**

Claude Opus 5.6 prompts and responses can be retained on Amazon Bedrock even though nobody changed anything for that model. An earlier decision explains it: someone enabled retention for another model, Claude Fable for example, and the account has no zero data retention confirmation from AWS or Anthropic. The cause is the reach of Bedrock's data retention setting, which spans the AWS account in each region where it was set, while still allowing an individual project to hold a separate setting.